**Translating `isinstance(x, dict)` to TypeScript**

In Python's toml 0.10.2, `isinstance(x, dict)` is false for a class instance, so the instance falls to the leaf path and is stringified. A positive prototype check, `proto === Object.prototype || null`, reproduces this, and the scratch-baseline port (Translation B) used it. An exclusion list does not: the rulebook-guided port (Translation A) excluded only arrays, null, tz classes and `CommentValue`, and recursed into every other class instance as a table. The run1-toml difference report in Anthropic's code-migration-kit-with-claude-code called B's check the faithful translation and ruled "native right" on row 11, the `isTable` definition.